A fishing-charter booking service is being merged with a marina-management company. One side calls Claude directly and the other buys through AWS, and the teams want to know whether their saved, reusable trip-planning assistant can exist in either place.

Claude Managed Agents is offered on four platforms, with beta status on each:

- Claude API
- Claude Platform on AWS
- Amazon Bedrock
- Claude Models on Google Cloud (Anthropic managed)

The feature's beta header is `managed-agents-2026-04-01`, and the Python SDK creates an agent through `client.beta.agents.create`. The marina team should pin down which AWS route it uses, since Claude Platform on AWS and Amazon Bedrock are separate entries. On Amazon Bedrock, some of how agents are defined works differently, so a setup written for the Claude API should be checked against the Claude Managed Agents for Amazon Bedrock guidance before it is ported.